**`claude -p` warning for unreachable localhost HTTP hooks**

`claude -p` gained a warning in Claude Code 2.1.359, released January 5, 2027. It is written to stderr, the standard error stream. The warning appears when the `claude -p` run can't reach an HTTP hook that is on localhost and skips your proxy. Both details are part of the condition: the hook is an HTTP hook on localhost, and it bypasses the proxy.